**Registering Google as an issuer for Claude API Workload Identity Federation. What do I put in the `jwks` field?**

Use discovery mode. Google makes its OpenID Connect (OIDC) discovery document publicly available, so Anthropic can validate Google-signed identity tokens through standard OIDC discovery. The federation issuer, which is the Claude Platform resource that registers who signs your workload's tokens, looks like this:

```json
{
  "name": "gcp",
  "issuer_url": "https://accounts.google.com",
  "jwks": { "type": "discovery" }
}
```

Set `issuer_url` to `https://accounts.google.com` and the `jwks` type to `discovery`. These values apply whether you type them into the **Connect workload** wizard in the Claude Console or submit them through the Admin API.